The MCP server behind a hotel chain's room inventory asks Keycloak about each token it receives, a practice called introspection. Those tokens are issued for agents in the chain's self-hosted Claude Managed Agents deployment, and the realm so far has only the deployment's client.

An MCP server that introspects tokens needs a second client in the realm that accepts the workload authorization grants. The administrator creates it with **Client authentication** on and **Standard Token Exchange** off.

Each client scope for the inventory server then carries two **Audience** mappers. The first puts the MCP server's URL in **Included Custom Audience**. The second names the introspection client in **Included Client Audience**. If the server did not introspect tokens, neither the second client nor the second mapper would be needed.